Thirteen fields are kept from Zoom's meeting response: `id`, `uuid`, `topic`, `type`, `status`, `start_time`, `duration`, `timezone`, `host_id`, `host_email`, `join_url`, `password` and `settings`. They form the object returned by `getMeetingDetails`, the sample function in "Meeting Details with Event Subscription", a guide in the partner-built Zoom plugin for Claude in anthropics/knowledge-work-plugins. A caller reads them directly from the result, as the guide's usage lines do:

```javascript
const meeting = await getMeetingDetails('123456789', accessToken);
console.log(`Join URL: ${meeting.join_url}`);
console.log(`Host: ${meeting.host_email}`);
```